Code changes can leave documentation out of date, and Brex's Product AI team set up CI/CD checks to detect when that might happen and prompt an update. For Hércules Gimenes, the team's Software Engineering Lead, current and trustworthy documentation is "so powerful." Anthropic's October 30, 2025 article lists this among the standard practices Brex developed as Claude Code adoption spread, under the name Automated Documentation.